**Checklist: what goes into an agentic modernization, and what comes out**

These lists come from Anthropic's "How to prepare for AI-driven code modernization projects," written by Jonah Ezekiel and Lexie Tonelli and dated September 23, 2026. In it, the certificate is the set of conditions a change must meet to be correct, and the promotion policy is the path that takes certified changes to production.

**Security and compliance prerequisites**

- Obtain a model access path for Claude Code that is approved for source code.
- Give the agentic workflow least-privilege access: it writes only to modernization branches and holds no production credentials.
- Scrub or mask secrets and PII from the modernization branch.
- Make every change traceable, with its PR linked to an agent transcript and certificate evidence.
- Run license and vulnerability checks on new dependencies.

**Central knowledge base**

Place everything the workflow may need on the file system or over MCP, within Claude's reach:

- the target (the end state of the modernization), the certificate and the promotion policy;
- the codebase and its documentation;
- whatever data sources or tooling the certificate requires.

The authors describe building the workflow as the easy part once this material is assembled.

**Outputs to keep**

The modernized codebase is only one result of the project. A team also ends up with the workflow that produced it, a written certificate for what counts as correct, a promotion policy that its change-management process has already accepted, and an evidence trail for every change that landed. The authors recommend codifying this playbook as a reusable asset, so the pattern is in place for the next upgrade or rewrite.